**To let Claude's browser and its other tools trade files, I mounted one shared volume and ran the container as root. Problem?**

Both choices go against the isolation guidance for the browser toolset (beta, Claude Python and TypeScript SDKs). The browser should share no filesystem with other tools that Claude can call, and it should run as a non-root user.

The full setup is a dedicated, minimal-privilege container or VM for each session. Make its root filesystem read-only where the browser allows that. From the host, mount only the upload and download directories that you configured, and mount nothing if you configured none. Remove the shared volume, and give each new session its own container or VM.